A podcast platform uses Claude to turn transcripts into show notes. The instructions sit in one long paragraph, and some outputs skip the guest list or write the title before the summary it should be based on.

For current Claude models, including Claude 4.6 and later models and Claude Haiku 4.5, Anthropic recommends giving instructions as sequential steps, in numbered lists or bullet points, when the order or completeness of steps matters. Here both matter: the title depends on the summary, and every part is required. The developer rewrites the paragraph:

```text
Produce show notes from the transcript by following these steps in order:
1. List every guest by name.
2. Summarize the episode in three sentences.
3. Write a title based on the summary.
4. List the books and links mentioned.
```

Each requirement now has its own line and an explicit position in the sequence.